**`max_tokens` cut Claude off mid tool call, so I dropped that response. Now my background job has a result. Do I append a new user message?**

No, use the existing one. With async tools on the Claude Messages API, leaving a response out of `messages` (a truncated one like yours, or an empty one) means the `user` message you sent last is still the end of the conversation. The new `tool_result` belongs in that same message.

One constraint applies: a message can hold only one result per call. Check what the message already has for this call before editing. It may contain nothing, the call's first `status: "running"` result, or a progress update. You add the result, replace the block, or leave the block alone depending on that and on whether the new result is running or final.